**When an MCP client cannot start its server**

Troubleshooting a Model Context Protocol (MCP) client's server command begins without the client: execute the command by itself and see whether the server comes up. If a relative path fails, replace it with an absolute one, as in this example for the TypeScript "Build an MCP client" tutorial:

```bash
node build/index.js node /Users/username/projects/weather/build/index.js
```

A Python server set up as a `uv` project needs its own dependencies at run time. The form that provides them is `uv --directory <folder> run <file>`.